**Design note: MCP server policy for our Claude Code rollout**

*Goal.* Developers may add a few approved MCP servers, the platform team supplies shared servers, and known-bad servers are blocked.

*Policy.* One managed settings file carries an allowlist and a denylist together:

```json
{
  "allowedMcpServers": [
    { "serverUrl": "https://mcp.sentry.dev/*" },
    { "serverCommand": ["python", "/usr/local/bin/approved-server.py"] }
  ],
  "deniedMcpServers": [
    { "serverName": "dangerous-server" },
    { "serverUrl": "https://*.untrusted.example.com/*" }
  ]
}
```

The allow entries admit one remote service by URL and one local script by command. On the deny side, the name entry lives in managed settings, so the name `dangerous-server` is enough for Claude Code to block that server.

*Shared servers.* We distribute remote servers through `managedMcpServers`, the managed setting that provides servers to every user while users keep their own. These need no matching allow entries, because Claude Code exempts every `managedMcpServers` entry from the allowlist check.

*Alternative considered.* A fixed set in `managed-mcp.json` would stop servers that users configure in Claude Code from loading, which conflicts with our goal. Its exemption is also conditional: an entry skips the allowlist only when its values use no `${VAR}` expansion outside `env`. A variable reference inside `env` keeps the exemption, while one placed in any other value loses it.

*Self-hosted runner.* The `claude-code-remote` server isn't in our allowlist. On the runner it skips the allowlist check and loads regardless, but with no entry matching it, it is limited to its repository tools. We accept that limit for the first phase.